Before designing a database table for a consulting firm's directory app, a developer wants to see one real response containing members' saved Claude instructions. A single cURL call to the Compliance API's user preferences endpoint, which is in beta and available only for Claude Enterprise organizations, shows the shape:

```bash
curl --fail-with-body -sS \
  "https://api.anthropic.com/v1/compliance/organizations/91012d09-e48b-438e-a489-1bebfd8fa6f9/user_preferences" \
  -H "x-api-key: $ANTHROPIC_COMPLIANCE_ACCESS_KEY" \
  -H "anthropic-version: 2026-10-21"
```

She substitutes her organization's UUID in the path and uses a Compliance Access Key with the `read:compliance_user_data` scope. An item in the `data` array looks like this:

```json
{
  "user": {
    "id": "user_01WxYzAbCdEfGhJkMnPqRsTu",
    "email_address": "priya@example.com"
  },
  "conversation_preferences": "Keep answers brief and cite sources.",
  "cowork_global_instructions": null
}
```

The `user` object supplies `id` and `email_address`. `conversation_preferences` is the member's **Instructions for Claude** in claude.ai, and `cowork_global_instructions` is their **Global instructions** in Cowork.